An engineering manager is deciding whether to recommend a whiteboard integration to her team, and she wants a full list of the ready-made commands it brings before she says yes.

The Miro plugin for Claude Code includes six custom skills, each named with a leading slash:

```
/miro-browse
/miro-diagram
/miro-doc
/miro-table
/miro-code-spec
/miro-code-review
```

Four of them deal with board content in general: /miro-browse explores and summarizes a board, /miro-diagram creates and updates diagrams, /miro-doc writes documents on the canvas, and /miro-table builds structured tables. The other two serve development workflows. /miro-code-spec extracts board content into local spec files, and /miro-code-review turns a pull request into a visual code review on a board. Her team need not memorize the names, because the right skill loads automatically when someone shares a board URL and describes the need in natural language.